ZDR (zero data retention) eligibility extends to Claude's computer use tool because it is client-side and your application controls where and how its data is stored. Screenshots, mouse actions, keyboard inputs, and any files in a session are captured and kept in your environment, not by Anthropic. Anthropic does process screenshot images and action requests in real time as part of the API call, and the API and data retention policy governs retention for those requests. Restrictions apply to Covered Models.